**Q: I assumed that since my app creates the video container in Zoom's Windows Meeting SDK Custom UI mode, it stays alive until I destroy it myself. Is that safe to rely on?**

No. According to the partner-built Zoom plugin in the anthropics/knowledge-work-plugins repository, the Zoom Meeting SDK for Windows may also destroy containers on its own, for example when the meeting ends. Your pointer can therefore outlive the object it refers to.

That is the reason the `ICustomizedUIMgrEvent` interface has two callbacks, `onVideoContainerDestroyed` and `onShareRenderDestroyed`. The first concerns the video container, the surface that meeting video is rendered on, and the second concerns the share render, the separate window for screen shares. Use them to null out your pointers. You register for these destroy notifications on the Custom UI manager with `pMgr->SetEvent(&listener)`.